Non-determinism is something Claude users might encounter on either of two routes: Anthropic's first-party inference service or inference through third-party cloud providers. The term means that identical inputs might produce different outputs across API calls. Setting temperature, the parameter that controls the randomness of predictions, to 0 does not remove it, and results at that setting will still not be fully deterministic.